**Q: With `agent_with_overrides` on Amazon Bedrock, I assumed the `tools` I pass get merged with the agent's existing tools. Is that right?**

They aren't merged. When you create a Claude Managed Agents session on Amazon Bedrock (beta API), the list overrides in an `agent_with_overrides` object are full replacements for that session. This applies to `mcp_servers` (maximum 20), `skills` (skills folders, maximum 20) and `tools` (maximum 256). The array you provide becomes the whole list, an empty array or null clears it, and omitting the field keeps the agent's value.

The `system` override takes up to 100,000 characters. Null clears the agent's system prompt, and omitting it preserves the prompt. This `agent` value clears the MCP servers and system prompt and keeps tools and skills:

```json
{
  "type": "agent_with_overrides",
  "id": "<agent ID>",
  "mcp_servers": [],
  "system": null
}
```